**We run one Claude Enterprise MCP tunnel from a Kubernetes cluster plus a Docker Compose VM. How many test calls should I plan for?**

Plan for as many as it takes, since there's no fixed count. When a tunnel spans several clusters or hosts, read the `mcp-proxy` log on every one, and have the member keep asking Claude to use a connector tool until each has recorded a new `request completed` line. A single successful call may leave one of them unchecked. On the VM, use this within 2 minutes of each call:

```bash
docker compose logs --since 2m mcp-proxy | grep "request completed"
```

One exception applies: if the procedure you're following names the install to test, you don't need a new line from all of them.